The `configs` list on an `agent_toolset_20260401` entry holds settings for individual prebuilt tools in Claude Managed Agents (beta). An item gives a tool's `name` and can turn that tool off with `"enabled": False`. This supports the guidance that an agent should receive only the tools it needs. The Python tool entry below disables web search and web fetch for a task that doesn't use the web:

```python
{
    "type": "agent_toolset_20260401",
    "configs": [
        {"name": "web_search", "enabled": False},
        {"name": "web_fetch", "enabled": False},
    ],
}
```